Some meeting summaries in a PHP note-taking app end halfway through a sentence, yet the logs show no failure. The app streams text from the Claude API with the Anthropic PHP SDK and saves whatever it has when the stream ends.

If the server closes the connection in mid-stream, the PHP SDK's stream ends with no error. The way to detect this is to check that a `message_stop` event arrived. Record whether you saw it while reading events, and treat the summary as incomplete if you did not.

Other mid-stream drops can raise the HTTP client's own exception. With Guzzle 7, a connection reset raises PHP's `\RuntimeException`. The SDK's broad `APIException` class does not cover a dropped stream, so the app should catch the HTTP client's exception as well as checking for `message_stop`.